**I assume `setup` is exempt from the container lockdown, since it has to write files?**

It isn't exempt. In the Compose file for a Claude Enterprise MCP tunnel, `setup`, `mcp-proxy` and `tunnel-client` each include `<<: *hardening`, which pulls in the same shared block:

```yaml
x-hardening: &hardening
  user: "65532:65532"
  read_only: true
  security_opt:
    - no-new-privileges:true
  cap_drop:
    - ALL
  logging:
    options:
      max-size: "10m"
      max-file: "3"
```

So `setup` runs as `65532:65532` with `read_only: true`, all capabilities dropped, `no-new-privileges:true` and the same log limits as the other two. It writes its output to `/data`, where the host's `./data` folder is mounted. Don't read this block as a finished security configuration, though. The files are a reference deployment, and adapting them to your organization's security requirements is your responsibility.